**Keeping proto-specs beside the code they lead to**

When the chain of artifacts sits in the same repository as the code derived from it, a team avoids the overhead of a separate repo. Anthropic's AI-native SDLC playbook ties the storage of `intent.md` proto-specs to repository layout. Intent that stretches across many repositories is the only case that justifies a dedicated intent repo, and a monorepo just uses a directory. A team with one product has the simplest option: an `intent/` folder inside that product's repo.